**Q: Is `zoomapp:inmeeting` really the scope most Zoom Apps use? And what else is on the list?**

Yes, the Zoom Apps SDK OAuth reference in the partner-built Zoom plugin (Anthropic's knowledge-work-plugins repository) marks `zoomapp:inmeeting` as the most common scope, and it covers in-meeting functionality. Under the heading "Required Scopes", that reference lists four OAuth scopes in total. The other three are `user:read`, for reading the user profile, `meeting:read`, for reading meeting details, and `meeting:write`, for creating or modifying meetings.